Code that handles `amazon-bedrock-invocationMetrics` falls into two groups after an upgrade to `anthropic` Python SDK 1.x, which no longer yields this Bedrock stream frame. Filters written to discard the frame have nothing left to do and can be deleted. Consumers that read the invocation metrics lose that data on 1.x, which is a decision for the project's owners to weigh; the SDK asks these users to open an issue.